# Code Review Checklist for a Zoom Webhook Endpoint

Reviewers of a Zoom webhook handler can ask the questions below. They draw on the webhook verification reference in the partner-built Zoom plugin, a Claude plugin in the anthropics/knowledge-work-plugins GitHub repository.

**Are both mechanisms covered?** The reference describes two. URL validation verifies the endpoint during setup, while request signature verification applies to each webhook request.

**Does the handler have a validation branch?** The plugin's Node.js example places one inside `app.post('/webhook', ...)`:

```javascript
if (event === 'endpoint.url_validation') {
  const hashForValidation = crypto
    .createHmac('sha256', WEBHOOK_SECRET_TOKEN)
    .update(payload.plainToken)
    .digest('hex');

  return res.json({
    plainToken: payload.plainToken,
    encryptedToken: hashForValidation
  });
}
```

The branch returns the received token with its hex HMAC-SHA256 hash. Events of other types get `res.status(200).send()` in the example.

**Which body does the signature check hash?** The reference recommends the raw body bytes that the web framework captured, which avoids JSON re-serialization mismatches. Its example selects the body with this line, using the re-serialized JSON only when no raw body is available:

```javascript
const body = req.rawBody ? req.rawBody.toString('utf8') : JSON.stringify(req.body);
```

**Are the four security best practices followed?** The reference lists them in this order:

1. Always verify signatures.
2. Check the timestamp to prevent replay attacks.
3. Use HTTPS endpoints only.
4. Keep the webhook secret secure.

The fourth item concerns both mechanisms. The examples use the same value, `WEBHOOK_SECRET_TOKEN`, as the HMAC key for the validation reply and for the per-request signature check.